To see where health and education outcomes overlap, a government has to combine data from separate departments. Anthropic illustrates this with a prompt asking for the ten districts where cervical cancer screening rates and girls' secondary school attendance both fall below the national median, plus three joint interventions for two ministries. Claude is the tool Anthropic presents for joining the datasets and drafting briefs that propose such shared interventions.